Malik uses the Claude app every day and has started a weekend project: a small script that summarizes his hiking notes by calling Claude programmatically. He wonders whether any subscription helps cover the cost of those calls, or whether every experiment comes entirely out of pocket.

The Claude API is the interface that code uses to send requests to Claude. Three plans include monthly credits for it: Claude Max, Claude Ultra and Claude Team. If Malik subscribes to Max, the individual plan priced at $100 per month on the web, he gets monthly API credits as one of its benefits and can put them toward his script's calls. An organization on the Team plan, or an individual on Ultra, also has monthly API credits included.